An engineering manager at a logistics firm has a checklist for a new project that will use the Claude API to sort incoming freight emails. His list has four items: get credentials for the code, bring two developers on board, arrange payment, and try a few ideas before anyone writes an integration. He assumes each item means a different website.

All four belong to one place, the Claude Console. An organization creates a Claude Console account to build with the Claude API, and the Console covers each line of his list. Credentials are API keys, which he creates there. The two developers are added as users on his team. Payment is handled by setting up billing. Trying ideas happens on the Workbench, where users experiment with Claude. The firm's API access is subject to Anthropic's Commercial Terms of Service.